Pointing the Anthropic CLI (`ant`) at Amazon Bedrock requires version 2.15.0 or newer and a region setting. Bedrock sits late in the order in which `ant` looks for credentials, so it is chosen only when no earlier source, such as `ANTHROPIC_API_KEY`, has matched. The region is given through the `--bedrock-region` flag or the `ANTHROPIC_BEDROCK_REGION` environment variable.